**Decision guide: subsection, sentence or table row in a Clinical Trial Forecast report**

The style guide of Anthropic's Clinical Trial Forecast skill (`prompts/STYLE_GUIDE.md` in anthropics/life-sciences) ties the room a topic receives to how much the forecast's uncertainty rests on it. The rule appears under the heading "Attention proportional to load", and it directs Claude away from spending prominence on the model's mechanics. Two questions settle most cases.

**Question 1: Is the topic one of the minor items?**

The guide names four of them:

- powering at the expected effect, when conditional power is about 0.99
- Monte Carlo error
- the two-seed check
- implementation housekeeping

If the topic is on this list, it receives one sentence or one line in a table. There is a single exception. An item from the list may become a subsection of its own only when it actually moves the estimate.

**Question 2: How large is the parameter's swing in the tornado?**

The tornado is the sensitivity analysis that shows how far each parameter moves the estimate, and that movement is its swing.

| Swing in the tornado | Treatment in the report |
|---|---|
| Below about 2 percentage points | A table row, not a section |
| Larger than that | Words roughly in proportion to the swing |

As a hypothetical case, suppose one parameter swings the estimate by 1 percentage point and another by 12. The first falls under the threshold and is recorded as a row in a table. The second earns extended discussion, and by the guide's test it would get roughly twice the words of a parameter with a swing of 6 points.